`items.actor` in `anthropic_beta_effective_spend_limits`, a data source of the public beta Anthropic Terraform provider, has two nested attributes. `scoped_api_key_actor` contains `scoped_api_key_id`. `user_actor` contains `deleted`, `email_address`, `name` and `user_id`. The boolean `deleted` is true only when the underlying account has been deleted. Both `email_address` and `name` are null when the account is unavailable or has been deleted, and `name` is also null when the account has no name set.

```hcl
data "anthropic_beta_effective_spend_limits" "all" {}

output "actors" {
  value = [for row in data.anthropic_beta_effective_spend_limits.all.items : row.actor]
}
```